How many rows does a public tide table hold? A sailing app's data checker has Claude scroll and count from screenshots, which takes many steps.

The browser use tool's `javascript_exec` member, on the Claude API's `browser_toolset_20260801`, can answer in one call. It is disabled by default and is turned on with `"configs": {"javascript_exec": {"enabled": true}}`. Claude writes an expression, not a `return` statement, and the executor (the application code running the browser) sends back the last expression's value as text. The input might be:

```json
{ "text": "document.querySelectorAll('tr').length" }
```

The code runs with the page's full privileges, including its cookies, storage and same-origin requests. Enable the member only in sessions that hold no credentials, such as this signed-out public page. Keep the domain allowlist that limits reachable sites in force, treat the returned value as untrusted input, and log the code Claude emits.